**I assumed Anthropic's customer-owned storage webhooks were real-time and would repeat until I fix the bucket. Is that right?**

Neither assumption holds. These organization webhook events (beta, Claude API) come from a bucket check that Anthropic runs once a day, so a day or longer can pass between a change in the bucket and the event about it.

Timing is relative to the check. `external_storage.failed` typically shows up around 15 minutes after the check that failed, and subsequent checks don't send it again while the bucket stays broken. `external_storage.recovered` typically follows within minutes of the next daily check that the bucket passes. Silence after the first failure event therefore doesn't mean the bucket is fixed.